A sales team's in-house developer is adding two buttons to their meeting app. One should switch on the company frame around a rep's video before a customer call, and the other should switch it off afterward.

Each button maps to one call in the Zoom Apps SDK Layers API. The feature is camera mode, which overlays content on the user's own camera feed. As shown in the Zoom plugin from Anthropic's knowledge-work-plugins repository, a Zoom App enters it by running a rendering context with the camera view:

```javascript
await zoomSdk.runRenderingContext({ view: 'camera' });
```

It leaves camera mode by closing that context:

```javascript
await zoomSdk.closeRenderingContext();
```

The plugin's quick start lists both `runRenderingContext` and `closeRenderingContext` among the capabilities passed to `zoomSdk.config()`. The plugin also warns that drawing too soon after starting fails silently, so its quick start draws inside an `onRenderedAppOpened` listener.